**Configuration-based commands (Claude Code plugins)**

A configuration-based command is a Claude Code plugin command that loads plugin-specific settings through an `@` file reference built on `${CLAUDE_PLUGIN_ROOT}`, the plugin directory's absolute path. It can add live context through bash execution, such as the current git branch. Anthropic's plugin-dev command-development reference recommends the pattern for commands that need consistent settings across invocations, and gives this example, where `$1` is the first argument:

```markdown
---
description: Deploy using plugin settings
allowed-tools: Read, Bash(*)
---

Load configuration: @${CLAUDE_PLUGIN_ROOT}/deploy-config.json

Deploy to $1 environment using:
1. Configuration settings above
2. Current git branch: !`git branch --show-current`
3. Application version: !`cat package.json | grep version`

Execute deployment and monitor progress.
```